A tier's monthly spend cap pauses API usage on Claude Models on Google Cloud (Anthropic managed) once the organization reaches it, and the pause lasts until the next month. The Start, Build, and Scale usage tiers each carry one. Requesting higher limits is how to raise the cap or get access back sooner. The cutoff can lag, because recent usage can take a few hours to count. Requests may keep succeeding past the cap during that time, and the customer pays for them.